A container image can ship with Claude Code plugins already in place, so that nothing has to be cloned again when the container runs. The image holds a read-only, pre-populated plugins directory, from which Claude Code registers marketplaces on startup and takes the cached plugins. Several such directories can be listed, joined by `;` on Windows and `:` on Unix. The environment variable pointing to them is `CLAUDE_CODE_PLUGIN_SEED_DIR`.

```json
{
  "env": {
    "CLAUDE_CODE_PLUGIN_SEED_DIR": "/opt/claude-seed"
  }
}
```